**Files API: permitted actions on uploads**

The self-hosted Claude Managed Agents Files API (preview) offers clients four actions on files: upload, list, read metadata, and delete. Downloading a file that was uploaded is not among them. An upload reaches the model when a message refers to it in an `image` block or a `document` block, at which point the server adds that file to the model requests of the session.